**`!status` in Claude Tag**

`!status` tells you whether Claude is still working on a task. Send it alone:

```text
@Claude !status
```

Use this Claude Tag command when Claude has gone quiet and you want to know where things stand before you follow up or restart the session. Claude answers with a short note only you can see and never posts that answer for others in the conversation. Checking doesn't interrupt work in progress or count as a new request. The command doesn't work in Slack Connect channels, which are shared with another company.